**Allowing zero or one tool call in a Claude Messages API request**

Sometimes a developer wants the model to judge for itself whether a tool is needed, but never to issue several tool uses in the same response. The beta Claude Messages API (`POST /v1/messages`) covers this with two values in the `tool_choice` body parameter. The decision stays with the model under the type `"auto"`, and the limit of at most one tool use comes from `disable_parallel_tool_use: true`. That flag is optional and is `false` when omitted, which means parallel tool use is not disabled.

```json
{"type": "auto", "disable_parallel_tool_use": true}
```